A developer building a recipe assistant wants Claude to work through hard substitution questions before answering, and has been pasting "think carefully first" into every prompt. The Claude Messages API (`messages/create`) has a request field for this, named `thinking`. Its `type` takes one of four values:

- `"adaptive"`: Claude determines whether and how much to think.
- `"disabled"`: no thinking.
- `"between_tools"`: no up-front thinking, with progress updates that come back with text.
- `"enabled"`: extended thinking, which is deprecated and works against a token budget.

For the recipe assistant on Claude Opus 4.8, where thinking is off unless requested, the request carries this field:

```json
{"thinking": {"type": "adaptive"}}
```

Support for the four values differs by model. Claude Opus 4.8, for example, returns a 400 error for `"enabled"` and for `"between_tools"`.